An app on the Claude API that serves most of its input from cache will see a wide gap between two ways of totaling the same eval run. Cached tokens cost less than fresh input, by an amount that depends on the model, so counting everything at one price (flat accounting) diverges fast from counting cached tokens at their lower price (cache-adjusted accounting). Working these sums from the rate card first can eliminate whole configurations before any eval is run.